**`client.beta.sessions.events.stream` in the Python SDK**

`client.beta.sessions.events.stream` opens the event stream of a Claude Managed Agents (beta) session, which is a running agent instance. Iterating over the stream yields real-time updates while the agent works. The arrival of `session.status_idle` means the agent has nothing more to do, so the loop can break there. In this example, `events` is a list holding a `user.message` event, sent once the stream is open:

```python
with client.beta.sessions.events.stream(session.id) as stream:
    client.beta.sessions.events.send(session.id, events=events)
    for event in stream:
        if event.type == "agent.tool_use":
            print(f"[Using tool: {event.name}]")
        elif event.type == "session.status_idle":
            break
```